**My scheduled cleanup task asked again for permission to delete files after a month. Can that be changed?**

It runs in the Claude tab of Claude Desktop on 3P, and our admin never set any expiry.

**Answer:** That's the default. A scheduled task in the Claude tab keeps its approval to delete files in a folder for 30 days while the managed-configuration key `mcpScheduledTaskApprovalLifetimeDays` is unset. Your administrator can set the key (Claude Desktop 2.7032.0 or later) to a whole number from `1` to `3650`, and the approval then lasts that many days. The same number also limits standing MCP tool approvals on scheduled tasks.

In two cases the prompt doesn't offer the deletion approval and stored ones aren't used: when the key is `0`, and when it's unset while `mcpPersistentAlwaysAllowEnabled` is `false`.